One architecture firm generates ten times more specification drafts than any other client of a small building-code assistant, and the flat subscription no longer covers what that firm consumes. The developer has started writing a metering script to recharge heavy users.

Linked billing, a beta feature on the Claude API, addresses this directly: each customer pays for the Claude usage in the product through their own Claude organization.

No firm can link until the developer's side is ready. The product is registered as an OAuth app in the Claude Console, and that setup happens once, before the first customer links. Every step of it needs the Admin role in the developer's Claude organization, so a developer without that role hands the work to a colleague who has it. The organization must also pay Anthropic directly, by prepaid credits or invoice; billing through a cloud marketplace rules the feature out.